# Retrospective: four fixes to our dataset-cleaning agent

Our agent on Claude Managed Agents (beta) cleans CSV exports and uploads the results with a vendor's CLI. These are the problems from the pilot and what we changed. "Session" means one run of the agent.

**Sessions paused almost immediately.** We created them with a `budget` of "25", intending twenty-five dollars. The amount is in cents ("500" is $5), so the hard cap was $0.25, and sessions paused with `budget_reached`. Changing the budget to "2500" resumed them. Removing it would have done so too.

**The vendor key was pasted into a prompt.** It now lives in a vault, the platform's store for secrets. Of the three credential types, `mcp_oauth`, `static_bearer` and `environment_variable`, the last is the one meant for a non-MCP API or CLI, and it is substituted at egress. We noted a limit for the future: it doesn't fit self-hosted sandboxes, where a custom tool keeps the secret host-side.

**Analysts got no reply during long lookups.** One slow tool call held up the conversation. Sessions are now created with `async_tools`, which lets the agent go on working and answering messages while the call runs. Our client changed too: it responds to each call when that call's event arrives.

**Quality checks were manual.** Someone compared every output with a checklist. We turned the checklist into a rubric and now send `user.define_outcome`, which starts a loop where a grader assesses the work and the agent iterates. Our client follows the evaluation through `span.outcome_evaluation_*` events.